The **Security Guidance** plugin starts working while Claude is still editing, before any code is committed. In a Slack channel where Claude Tag has this Anthropic plugin turned on, Claude receives warnings about risky patterns as it changes files. These edit-time warnings come in addition to the plugin's review of the repository's changes at commit, at push, and at the end of a reply. Channels don't get the warnings automatically, since **Security Guidance** is off by default, and the warnings never block a commit or a push.